The sample `run_cell` wrapper in `sweep.md`, from Anthropic's eval-audit-and-sweep skill, returns a dictionary of five metrics for one cell, which is one model, thinking and effort combination. Here `n` is the number of examples, `passes` the count the judge accepted, `secs` the summed time, and `lats` the list of per-example durations. Both per-success values become `float("inf")` if nothing passed.

```python
n = len(examples)
return {
    "pass_rate": passes / n,
    "cost_per_task": cost / n,
    "cost_per_success": cost / passes if passes else float("inf"),
    "secs_per_success": secs / passes if passes else float("inf"),
    "p50_latency": sorted(lats)[n // 2],
}
```